**Q: I'm building a Slack bot on Claude Managed Agents in Python. Should each message get its own session, and how do I track which conversation a session belongs to?**

The Claude Cookbook's Slack data analyst bot (April 8, 2026) creates one session per Slack thread and records the thread's coordinates in the session's `metadata`. Anyone reading the event stream then knows where to reply. The call lives in the beta namespace of the Anthropic Python SDK:

```python
session = client.beta.sessions.create(
    environment_id=ANALYST_ENV_ID,
    agent={"type": "agent", **ANALYST_AGENT},
    resources=resources,
    title="".join(c for c in question if c.isprintable())[:80],
    metadata={"slack_channel": channel, "slack_thread_ts": thread_ts},
)
```

`ANALYST_ENV_ID` identifies an existing environment, `ANALYST_AGENT` is a dictionary holding the saved agent's `id` and `version`, `resources` lists any files to mount, and `thread_ts` is the Slack thread's timestamp.